After a conversion from a spreadsheet to a JSON file, a handful of test cases for a bus-timetable assistant on the Claude API fail under every prompt the developer tries. Opening one by chance, he finds a question cut off halfway and an empty answer field. His plan is to fix such rows as he stumbles on them.

Programmatic checks, the first tier of an eval audit, find them all at once. A short script loads the full case set, tests each row for schema validity (whether it has the expected structure), counts missing fields, and flags rows that are obviously malformed. The same script can report duplicates, label balance and length distributions.

Scripted checks cost little and touch every case. They expose skew, duplicates, truncation and broken rows whether the set holds fifty items or five thousand.